The address `mcp.bloodwork.md` is where a connector in one Claude marketplace plugin connects. Two skills come in the same package. The first, `bloodwork-own-results`, covers a person's own blood tests, and the second, `bloodwork-reference`, covers lookups about markers, panels and conditions. Both the connector and the plugin that includes all three parts are named Bloodwork.